Several charts in a university lab's Grafana setup went blank overnight. Dele, the systems administrator, suspects that the connections feeding them are broken. He also has a new system whose data he has been meaning to hook up. Can he approach both jobs from Claude?

The Grafana MCP Server lists a tool that fits each. It is a plugin in the Claude marketplace on claude.com, and datasources are one of the areas that its description names, alongside dashboards and alerting. Its datasource tools include `check_datasources_health` and `create_datasource`. By their names, the first applies to the blank charts, since it concerns the health of datasources, and the second applies to the new system, since it concerns creating a datasource.

Dele would begin at the plugin's marketplace listing and select "Add to Claude".